**What the Chat and Chat + Claude Code seats include**

Chat and Chat + Claude Code are the two seat types on legacy usage-based Claude Enterprise plans, and neither is offered for new contracts.

| Seat type | Includes |
| --- | --- |
| Chat | Claude on web, desktop, and mobile apps |
| Chat + Claude Code | Everything in Chat, plus Claude Code access |

An organization can mix the two, assigning Chat + Claude Code to members who need coding workflows and leaving the others on Chat.